A plain Claude Messages API request never summarizes its history at a token count, since that behavior is opt-in. To have summarization begin at the default of 150,000 input tokens, the request sends a beta header and lists an edit, as in this Python call:

```python
response = client.beta.messages.create(
    betas=["compact-2026-01-12"],
    model="claude-opus-5-6",
    max_tokens=16000,
    messages=messages,
    context_management={"edits": [{"type": "compact_20260112"}]},
)
```

The header is `compact-2026-01-12`, the strategy is `compact_20260112`, and together they enable threshold compaction, a beta feature.